**Loading an MCP tool upfront without holding up startup**

An MCP server author can ask Claude Code to put one tool in context immediately, so Claude needs no tool search step to find it, and this request doesn't cause startup to wait on the server. Users keep the ability to overrule it by deferring every tool from that server, which they do with `"alwaysLoad": false` in the server's configuration entry on v2.1.287 or later. Authors make the request by giving the tool's `_meta` object this entry:

```json
{ "anthropic/alwaysLoad": true }
```